**I hand-write our macOS profiles and like to keep things tidy, so I bundled the Claude Desktop and Claude Code preferences into one payload. It installed without errors, but one app's settings never showed up. What happened?**

Bundling is a likely cause. When a single `com.apple.ManagedClient.preferences` payload lists several preference domains, macOS can apply one of them and drop the rest, and it reports no error when it does. In a profile you write yourself, give Claude Desktop's domain, `com.anthropic.claudefordesktop`, a payload of its own. Keep it separate from every other preference domain, and that includes Claude Code's.